An executive assistant at a manufacturing firm wants Claude to look up contracts for her manager. She has an account on the legal team's platform, Chamelio, and has found its connector on the Claude marketplace. A colleague mentions that there may be a setup step she cannot do herself.

The colleague is right. Using the Chamelio connector in Claude requires Chamelio's MCP feature, and the person who turns that feature on is the organization's Chamelio admin. Her next move is to find out who the admin is and ask for the MCP feature to be switched on. With that requirement met, the connector lets Claude search the contract repository, track and start legal requests, and hand complex questions to Chamelio's AI legal agent, with each tool running as her signed-in Chamelio user.